The 10-second buffer in the Zoom plugin's S2S (Server-to-Server) OAuth with Redis example is the gap between the end of the Redis cache entry and the actual expiration of the Zoom access token. The token is cached for `expires_in - 10` seconds. According to the example, found in anthropics/knowledge-work-plugins, this buffer prevents race conditions.

```javascript
const setToken = async (redis, { access_token, expires_in }) => {
  // Cache with TTL (10 second buffer before actual expiration)
  await redis.setex('access_token', expires_in - 10, access_token);
};
```